A two-person agency maintains two language-school sites. One is a Vue single-page application (SPA) and the other runs on Nuxt 3. Both are getting video lessons, and the junior developer asks whether the two projects need the same precautions about where the video code runs.

They do not, according to the framework-integrations guide in the Zoom plugin, a partner-built plugin in Anthropic's knowledge-work-plugins repository. The Zoom Video SDK must run client-side, in the browser. For a Vue SPA the guide lists "No special handling needed". For Nuxt 3 it gives two solutions: a `.client.ts` plugin or the `<ClientOnly>` component.

The guide's client-only Nuxt 3 plugin looks like this:

```typescript
// plugins/videosdk.client.ts
import ZoomVideo from '@zoom/videosdk';

export default defineNuxtPlugin(() => {
  return {
    provide: {
      zoomVideo: ZoomVideo,
    },
  };
});
```

A page then reads it with `const { $zoomVideo } = useNuxtApp();` and can call `$zoomVideo.createClient()`.